**Holding back a reply while tests run for 4 minutes**

After telling Claude that `run_tests` is still running, a tool loop on the Claude API may receive a `tool_use` block with `"name": "wait"` and an empty `input`. The loop doesn't reply yet. Once the test run ends, a single `user` message carries two `tool_result` blocks: a brief answer to the wait tool call and the late result for `run_tests`. In Python:

```python
messages.append({
    "role": "user",
    "content": [
        {"type": "tool_result", "tool_use_id": "toolu_02", "content": "A result arrived."},
        {"type": "tool_result", "tool_use_id": "toolu_01", "content": "227 passed, 1 failed: test_login"},
    ],
})
```

Here `toolu_02` is the `wait` call and `toolu_01` is the test call.